Fatima is writing next year's tooling plan for a logistics team. A senior developer wants the advising feature that he uses on his personal account made part of the standard workflow, and the team runs on Claude Platform on AWS.

The feature is Claude Code's Advisor, and the main planning fact is that it is deprecated: it turns off starting in January 2027. Until then it works with a Claude subscription and the Anthropic Console. On Claude Platform on AWS and Google Cloud (Anthropic managed), it works with Claude Code v2.1.300 or later. It is not available on Amazon Bedrock, Google Cloud (Google managed), or Microsoft Foundry. Fatima's team can use Advisor for now if their installs are at v2.1.300 or later, but her plan shouldn't depend on it from January 2027 onward.